A client that answers tool calls for a Claude Managed Agents session has four jobs against the API: posting events, watching live events, reading past events and checking the session's status. In the TypeScript SDK's beta namespace these map to `sessions.events.send`, `sessions.events.stream`, `sessions.events.list` and `sessions.retrieve`, all addressed by session ID. Anthropic's reference custom tool loop (`@anthropic-ai/sdk` 1.19.0 or later) builds that `sessions` object with a retry setting of 10.

```typescript
import Anthropic from "@anthropic-ai/sdk";

const client = new Anthropic();
const sessions = client.withOptions({ maxRetries: 10 }).beta.sessions;
```